**I typed `/ide` in the Claude Desktop Code tab and got `isn't available in this environment`. Then `/config` opened a settings window instead of the panel I know from the terminal. What's going on?**

Both results are normal. Built-in Claude Code commands that open an interactive panel in the terminal act differently in the Code tab. `/config` takes you to **Settings > Code** or **Settings > Claude Code**, while some others, `/ide` included, answer with the message you saw.

When you need to manage permission rules and configuration, either edit the settings files directly or run those commands from the standalone Claude Code CLI.